A log-triage agent built on the Claude API occasionally keeps searching files forever. Its developer added a counter that kills the loop after a fixed number of rounds, but killed runs return nothing useful.

That counter is a cap on calls per task. It is a stop: the application code enforces it and the model can't see it. For limiting calls, the matching signal, something the model sees but nothing enforces, is a last-call message.

On the turn before the cap, the code tells the model that its next call is its last, so it answers before being cut off. The message goes in as a new message or, in the in-message form, at the end of each of that turn's tool results. Check the target model's migration notes first, since some Claude models read harness text near tool results as a possible prompt injection.